**Where do vuln reports for Claude for Financial Advisors go?**

They go to HackerOne, which is where Anthropic's security program is managed, according to the security policy of the anthropics/claude-for-financial-advisors repository. Once you have validated a vulnerability in the plugin, file it through the HackerOne submission form at https://hackerone.com/4f1f16ba-10d3-4d09-9ecc-c721aad90f24/embedded_submissions/new. The guidelines for the program sit on a separate page, the Anthropic HackerOne page at https://hackerone.com/anthropic. Note the word "validated": the form is described as the place for vulnerabilities you have confirmed. The same policy asks reporters not to use public GitHub issues for security problems.